A junior litigator is about to rely on a draft memo full of case citations and wants to know whether anything has checked them. With the Claude for Legal plugins, the answer depends on whether a research tool is connected: the repository's README says citations are unverified without one, and advises connecting a research tool at the very start because everything else works better with it.

The plugins' citation guardrails look for four research tools in particular: CourtListener, Trellis, Descrybe and Solve Intelligence. These are reached through MCP connectors, the servers that link Claude to outside systems. If none is connected, she should treat the memo's citations as unverified. In every case, Claude for Legal output is a draft that an attorney reviews and verifies.